**Using a custom deployment name with Claude Code on Foundry**

A Microsoft Foundry deployment called `team-opus-prod` does not reveal that it serves Opus 4.8, and Claude Code works out the model from the deployment name found in the model variables. There are two ways to make the model identifiable. One is to give the deployment its model ID as a name, like `claude-opus-4-8`. The other keeps the custom name and adds a mapping in `settings.json`, with the model ID as key and the deployment name as value, under `modelOverrides`:

```json
{"modelOverrides": {"claude-opus-4-8": "team-opus-prod"}}
```